Someone who wants to publish posts now, schedule others for later, check what is waiting in the queue and see which posts performed can do those things with one Claude marketplace plugin. The posts are the person's own, and they go to accounts that the same person has connected. That plugin is called Hermoso Social Scheduler.